A user who reaches Claude for Excel, PowerPoint, Word, or Outlook through a third-party platform connection cannot have Claude fetch a web page, though searching the web works on some of those connections. Signing in with a Claude account enables both. In Claude for M365, the tool restricted to Claude account sign-ins is web fetch, and the one also offered on certain third-party connections is web search.